**New to this. I passed the proxy URL to a self-hosted runner, but how can I see that the runner picked it up?**

Read the runner's startup log. Once a Claude Code self-hosted runner has the address of the self-hosted Agent Proxy (public beta), it logs this text, with the address after it:

```text
Every session on this runner goes through the agent proxy at
```

The address has the form `https://<proxy-host>:8443`, set with the `--agent-proxy-url` flag or the `SELF_HOSTED_RUNNER_AGENT_PROXY_URL` environment variable.

Check your scripts as well. A wrapper script or lifecycle hook that starts `claude` without passing along the runner's environment variables can let sessions connect directly, with no error.